**`model="claude-opus-5-6"` as the standing choice**

`claude-opus-5-6` is the default pick for most Claude API tasks, at $4.00 per 1M input tokens and $20.00 per 1M output tokens. Other models come in for particular workloads: `claude-sonnet-5-6` for high-volume production and `claude-haiku-5-5` only for simple, speed-critical jobs. A basic call with the Anthropic Python SDK:

```python
response = client.messages.create(
    model="claude-opus-5-6",
    max_tokens=16000,
    messages=[{"role": "user", "content": "Explain quantum computing"}]
)
```